An existing eval for a car-repair Q&A bot on Claude writes rows keyed by `id`, with timing saved as `seconds` and token counts as `tokens`. Its maintainer wonders how much must be renamed before using the hill-climbing workflow in the Claude API skill (`/claude-api hillclimb`), which re-scores an app against a fixed eval each round. The case identifier can stay: the report adapter that reads `results.jsonl` accepts `id` or `case_id` as other spellings of `prompt_id`. Performance keys get no such leniency and are read by exact name, so timing must be `latency_s` and token counts must sit in `usage`, alongside `tool_calls` and `web_searches`:

```json
{ "id": "case_17", "rep": 0,
  "latency_s": 12.4,
  "tool_calls": 2, "web_searches": 1,
  "usage": {"input_tokens": 1200, "output_tokens": 480} }
```